**Briefing for Study Clinicians: Judging Whether an Adverse Event Is Related**

*Subject:* relatedness assessment under the NIH/FDA Phase 2 and 3 protocol template that ships with the clinical-trial-protocol skill in Anthropic's anthropics/healthcare GitHub repository.

**Who decides, and on what basis.** In the template's example text, the clinician who examines and evaluates the participant assesses the relationship of every adverse event (AE) to the study intervention. The assessment rests on temporal relationship and clinical judgment. Certainty about causality is then graded on one of two example scales: a two-category one (Related, Not Related) or a five-category one (Definitely Related, Probably Related, Potentially Related, Unlikely to be related, Not Related).

**What must be weighed.** Other possible causes have to be considered, including the natural history of the underlying disease, concurrent illness, concomitant therapy, study-related procedures, accidents and other external factors. The template pairs that list with a firm rule: "In a clinical trial, the study intervention must always be suspect."

**Applying the two-category scale.** "Related" covers an AE that is known to occur with the intervention, one with a temporal relationship to it, or one that the intervention has a reasonable possibility of having caused, meaning there is evidence to suggest a causal relationship. "Not Related" covers an AE with no reasonable possibility of causation by the intervention, no temporal relationship between intervention and onset, or an established alternate etiology.

**What the rating does not decide.** Whether the intervention is a drug, biologic or device, the relatedness assessment belongs to the documentation process. It is not a factor in determining what is or is not reported in the study, so a "Not Related" rating is no basis for leaving an event out. If there is any doubt whether a clinical observation is an AE, the event should be reported.